**Q: My target has a structure on its own and also a few bound to its receptor and to an antibody. I figure the bound ones are worth giving Binder Gauntlet too. Right?**

Yes. The guide for Binder Gauntlet, the de novo miniprotein binder skill in Anthropic's `anthropics/life-sciences` marketplace, says the experimental structures you supply should include complexes with natural partners or existing binders if they exist.

It gives two reasons. First, such complexes show which surfaces of the target are functional. Second, they supply the positive controls, meaning the natural partner or known binders that the gauntlet runs through the same screen as your designs. Provide them as mmCIF or PDB files from the Protein Data Bank.